The address api.pagespool.com is where the component "Pagespool for Arnis" connects. That component is one of a pair; its companion is called real-city-map-design-for-minecraft. Together the two make up the listed contents of a Claude marketplace plugin from Pagespool that offers a Minecraft world of a named real town, and the plugin's title is Real City Map Design for Minecraft.